**Recording that one Jira issue blocks another**

To mark a dependency between Jira Cloud issues, an agent picks a link type such as `Blocks`; the others are `Cloners`, `Duplicate`, `Relates` and any custom types, all listed by `GET /rest/api/3/issueLinkType`. A link that already exists is read or removed with `GET` or `DELETE` on `/rest/api/3/issueLink/{id}`. For a new one, the jira plugin in Anthropic's claude-tag-plugins repository shows a body with both issue keys and a comment written in Atlassian Document Format:

```
{"type":{"name":"Blocks"},"inwardIssue":{"key"},"outwardIssue":{"key"},"comment":{"body":<ADF>}}
```

That body goes to `POST /rest/api/3/issueLink`.